**Why the order of a list matters for browser login**

An administrator at a property-management startup has single sign-on configured for a self-hosted Claude Managed Agents server. Her issuer entry lists several audiences in no particular order. Before inviting colleagues to the browser interface, she asks whether she must register yet another application with the identity provider.

She can reuse an existing one. The console, which is the webpage the server serves at its API address, signs people in through the application registered for the terminal login, the flow that lets developers log in from a terminal.

The ordering of her list does need attention. The console checks every token against the first entry of `audiences` in the issuer entry. She should therefore move the terminal-login application's audience to the top of `audiences`, ahead of the others.